**Why Binder Gauntlet begins with PD-L1**

Binder Gauntlet, a guide and Claude Code skill in Anthropic's life-sciences GitHub repository for designing and checking de novo miniprotein binders, uses one domain of human PD-L1 as its sample target. PD-L1 stands for programmed death ligand 1 and is encoded by the gene *CD274*. It is the immune-checkpoint ligand that several approved antibody drugs block. The receptor PD-1 engages a face on its N-terminal IgV domain, and that domain is what the sample works on.

The design construct is residues 18–132 of the full-length human sequence, UniProt Q9NZQ7. This 115-residue slice is written by the fetch script to `target/construct.fasta`, and every candidate binder is refolded against it.

The sample's README gives several reasons for calling the domain a good first target. It is single and rigid, it has many public structures, and its functional face is well characterised. Public complexes also exist with both the natural partner and an engineered high-affinity partner, and these double as positive controls. The natural complex is PDB 4ZQK, an X-ray structure at 2.45 Å of human PD-1 with human PD-L1. Its PD-L1 chain covers the construct in UniProt numbering, the PD-1 footprint in it guides the choice of binding site, and its PD-1 chain is the natural-partner control. The engineered complex is PDB 5IUS, solved by X-ray at 2.9 Å, in which a high-affinity PD-1 variant binds the same face more tightly and supplies the second positive control.

A warning comes with the recommendation. The README states that those same properties make PD-L1 an *easy* target for structure-based design, and it tells users not to read a good run on it as a forecast for their own targets.